A file used with Claude does not have to be kept indefinitely, because the feature that handles file upload, download and references in messages also covers expiration. That feature is the Claude Files API, which works with a documented set of supported file types. For expiration, the identifier to look for in the Files API is `expires_in_seconds`.